After a contributor meeting on a Model Context Protocol (MCP) design question, Jonas volunteered to write up the outcome. His draft was one line: "We went with option B."

That note leaves out most of what the project expects. SEP-994, the MCP communication guidelines proposal created on 2025-07-17, lists five elements of decision documentation:

- the decision makers
- the background context and motivation
- the options considered
- the rationale for the chosen approach
- the implementation steps

Jonas should therefore name who decided, explain the problem that prompted the question, describe option B alongside the alternatives, say why B was picked, and lay out how it will be carried out. Because this is a technical decision, the record goes in a public place: GitHub Issues or a SEP, the project's proposal format.